**A pairing session: reading an unfamiliar Claude API service**

Dana inherited a service that calls several Claude models, and she asked Ravi to walk through its configuration with her.

**Dana:** One line says `claude-opus-5-5` and another says `anthropic.claude-opus-5-5`. Is one of them a typo?

**Ravi:** Both are Claude Opus 5.5. The first is its ID on the Claude API, and the second is its ID on Amazon Bedrock. For how naming works in general, read "Model IDs and versioning" at https://platform.claude.com/docs/en/about-claude/models/model-ids-and-versions. It explains three concepts, which are model IDs, aliases and pinned snapshots.

**Dana:** How long can we rely on this model?

**Ravi:** Claude Opus 5.5 has the status Active (legacy), and its retirement is set for no sooner than September 22, 2027. It is still available, although Claude Opus 5.6 is the current Opus model and the suggested migration target.

**Dana:** The config names four other models. Do I look up each one separately?

**Ravi:** One page handles all of them. "Model deprecations", at https://platform.claude.com/docs/en/about-claude/model-deprecations, lists the lifecycle status and the retirement commitment for every Claude model.

**Dana:** Both addresses contain `about-claude`.

**Ravi:** There is a third general reference under that same path, `platform.claude.com/docs/en/about-claude/`. It is Pricing, the full price list. You can think of the three as answering what a model costs, what a model is called, and what has been committed about its retirement.

Dana added a comment with the versioning link above the ID lines and opened the deprecations page to check the remaining four models.